For a product with three customers who use Claude through it, attribution on the Claude API takes three creation calls in total, one for each customer, no matter how many requests follow. Each call returns an opaque identifier that contains none of the details the developer provided, and the developer includes it on all requests made for that customer. The identifier begins with `uprof_`, the object it names is a user profile, and the endpoint that creates it is `POST /v1/user_profiles`.